**Our Java app touches memory stores, vaults and deployments in the Claude beta APIs, not just sessions. Does the v3 enum cleanup reach those packages?**

It does. In Anthropic's Java SDK v3 (Claude API version `2026-10-21`), the removed enums are those with a single member backing a required field. Nearly all were the `type` of a class in one of nine packages under `com.anthropic.models.beta`: `agents`, `deploymentruns`, `deployments`, `dreams`, `environments`, `memorystores`, `sessions`, `userprofiles` and `vaults`. All three of yours are on that list. The affected fields are now a `JsonValue` supplied by the builder, the design `TextBlockParam` already had.

Leave optional fields alone when you edit. The `type` of `BetaManagedAgentsBashToolConfigParams` is one, and it still uses an enum.